**Where in the Claude Console do I tell a workspace which bucket to use? I can't find a field for it.**

Go to the Data retention page (https://platform.claude.com/data-controls/retention). For Enterprise Frontier Safeguards (EFS, in beta), there are two steps:

1. Connect the bucket under **Storage destinations**. A connected bucket is called a storage destination.
2. Select it for the workspace. Under **Sealed Safety Data storage**, it becomes the Safety data bucket, which holds encrypted prompts, responses, and model reasoning. Under **Safety Case and Transcript storage**, it becomes the Case bucket, which receives Transcripts and Safety Cases that your team can read.

If the workspace uses both settings, pick the same bucket in each. A different bucket might not receive Transcripts and Safety Cases, even when the save succeeds.